# Timeline of a first cwc-makers onboarding session

The cwc-makers plugin is among Anthropic's own plugins in the `claude-plugins-official` marketplace for Claude Code. It handles onboarding for the Code-with-Claude Makers Cardputer kit (claude.com/cwc-makers), whose hardware is the M5Stack Cardputer-Adv. A first session unfolds in the following stages.

**The start.** The user connects the Cardputer-Adv by USB-C and types `/maker-setup`.

**Fetching the code.** Claude clones `moremas/build-with-claude`, the upstream repository. A vendored copy of `pyserial` is part of that repository.

**First run of the scripts.** The onboarding scripts install `esptool` on their own the first time they are run.

**Provisioning.** Claude detects the device, flashes it with UIFlow 2.0 firmware, and installs the Claude Buddy + Hello + Snake app bundle. The plugin's `/m5-onboard` skill is the playbook for this stage, spanning detection, flashing, installation and the gotchas along the way. Onboarding also includes one manual action, a press of the download-mode button on the device's back, which Claude talks the user through.

**Handover.** The session ends with a functioning pocket computer. The Cardputer-Adv pairs with Claude Desktop, and BLE is the link between them.

**Afterwards.** Later app work belongs to a second skill, `/cardputer-buddy`. It is designed for iterating on apps once onboarding is over, with push, tail and REPL as its tasks.